A database lookup can return an address that isn't the same as the one your user has, and linking on that result could let the user into someone else's account. For example, `ana.lee+work@example.com` and `analee@example.com` must be treated as different, since dots and `+` suffixes stay in place and only A to Z get lowercased. Before you allow an authentication library to link accounts by email in a Sign in with Claude flow, currently in beta, confirm that it obeys this email comparison and all remaining account-linking rules.